Filtering designed binders on a structure predictor's confidence improves the hit rate in the lab, yet it gives no prediction of affinity. Developability descriptors, the computed properties such as net charge or the largest hydrophobic patch, are displayed beside references instead of being scored as a pass or a fail. These two statements are claims of the binder-gauntlet skill from the anthropics/life-sciences repository, and they form part of the limits language that Claude is told to include in the skill's validation dossier.